An architect's firm holds several client reviews on Zoom each day, all using the same markup app. The developer needs every attendee of one meeting to land in the same sync room, and he needs each meeting's room kept apart from the others.

The Zoom Apps SDK provides a suitable name through `getMeetingUUID()`, as the Collaborate mode guide in the Zoom plugin for Claude explains. That plugin is in Anthropic's knowledge-work-plugins repository.

```javascript
const { meetingUUID } = await zoomSdk.getMeetingUUID();
```

The UUID is unique per meeting instance, so two reviews get different values. It is also consistent across all participants, so everyone in one review gets the same value. Those two properties let it serve as the room identifier for state synchronization, whether as a Socket.io room, a Y.js document name or a Redis key. The guide's setup example lists `getMeetingUUID` among the capabilities passed to `zoomSdk.config()`.